To find its oldest agent jobs for cleanup, a museum's audio-guide tool downloads every job, sorts them in memory by date, and takes the first few. The listing always arrives with the most recent at the top, so the developer assumed the local sort was unavoidable.

Newest first is only the default. When listing Claude Managed Agents (beta) sessions with `GET /v1/sessions`, the `order` query parameter sets the sort direction by creation time. It takes `asc` or `desc`, and it is `desc` when omitted. Asking for `asc` puts the oldest sessions on the first page:

```
GET /v1/sessions?order=asc&limit=20
```

Results are paginated, with `limit` as the page size. The `next_page` cursor in each response encodes the `order` of the request that produced it. Follow-up requests that pass it as `page` need `order=asc` again, since a different `order` returns a 400 error.